The lead of a small team making a customer-support chat tool in Rust has a checklist for any library they adopt. Replies should appear on screen as they are generated, some answers must come back in a fixed structure, failed calls should be tried again, long lists should be fetched page by page, and calls should show up in their tracing setup.

The Rust SDK for the Claude API, in public beta since December 16, 2026, covers each item. Its requests and responses are typed, and it also supports streaming, structured outputs, retries, pagination, and tracing with OpenTelemetry, an observability framework for collecting traces. The team installs it from crates.io with `cargo add anthropic`. Before version 1.0, its minor releases may include breaking changes.